`POST /v1/organizations/claude_tag/bundles/{bundle_id}/domains` adds a domain entry to a Claude Tag bundle. The body has a `match` object that names the hosts and an `action` object whose `type` is `allow` or `block`. The endpoint belongs to the Claude Tag API, which is in beta for Claude Enterprise organizations. A `block` entry does not apply to Claude's fetch tool or plain HTTP requests, which follow the environment's network access. This request allows a status page:

```bash
curl -X POST \
  "https://api.anthropic.com/v1/organizations/claude_tag/bundles/$BUNDLE_ID/domains" \
  -H "content-type: application/json" \
  -H "x-api-key: $ANTHROPIC_API_KEY" \
  -H "anthropic-version: 2026-10-21" \
  -H "anthropic-beta: experimental-claude-tag-2026-10-21" \
  -d '{
    "match": {"hosts": ["status.example.com"]},
    "action": {"type": "allow"}
  }'
```